**Why does my upload return 400 on a self-hosted server?**

*My file upload code works against the hosted service. Pointed at our self-hosted Claude Managed Agents server, the same request gets a `400`. Is the upload format different?*

Uploading works the same way, but your request probably lacks a beta flag. The Files API is in preview on self-hosted servers, and clients must add the `self-hosted-files-2026-12-09` beta.

The requirement goes beyond uploads. Your server answers `400` to a request without that beta if it does any of these:

- uploads a file
- lists files
- reads a file
- downloads a file
- uses a file

Check the requests that reference a file by its ID as well as the upload itself.